**When is the openshell-policy-advisor skill supposed to kick in?**

Three situations call for it, according to its description: an OpenShell sandbox returns `policy_denied`, the sandbox mentions `policy.local`, or a narrow network policy proposal is needed. The skill is a SKILL.md file headed "OpenShell Policy Advisor", part of NVIDIA OpenShell's policy advisor guide, and its frontmatter spells the triggers out:

```yaml
---
name: openshell-policy-advisor
description: Use when an OpenShell sandbox returns policy_denied, mentions policy.local, or needs a narrow network policy proposal.
---
```

Here `policy_denied` is the failure a request gets when it is denied, and `policy.local` is the host where the agent inspects the current policy and submits proposals. A copy of the file sits in the anthropics/claude-quickstarts repository.